**The HubSpot connection in Claude Tag is read-scoped**

The HubSpot connection in Claude Tag, which links a Slack channel to the HubSpot CRM, is created with read scopes. Prompts sent to `@Claude` in that channel therefore pull records and do not change them. A marketer can ask which leads from a webinar campaign have no owner, or which leads stalled and at what stage, and Claude posts what it finds in the thread while the HubSpot records stay as they were.